**Can Claude for Teachers make me a quick math quiz that shows *why* kids are getting something wrong? I don't want thirty questions, just a pulse check.**

The `k12-check-for-understanding` skill in the anthropics/k12-teacher-skills repository fits that need. It builds a formative check of 1–3 items for a math standard, so it stays short. The distractors, meaning the wrong answer choices, are drawn from documented misconceptions. Along with the items, you get a teacher guide that routes each response to a next step, so a student's answer tells you what to do afterward. The skill is described for math standards specifically, and its upper size is three items.